**What API an LLM gateway needs for Claude Desktop on 3P**

Streaming and tool use are both mandatory for any self-hosted LLM gateway that sits behind Claude Desktop on third-party (3P) and forwards its model requests. An administrator who is evaluating LiteLLM, Portkey, or an in-house proxy should confirm that it speaks the Anthropic Messages API and supports those two features. The endpoint where this support must exist, and the one that can't be skipped, is `POST /v1/messages`.